Something in the firewall rules is too strict, and Ingrid, on call, is tempted to delete them for ten minutes to see whether traffic recovers while the proxy keeps running.

With the Claude Code self-hosted Agent Proxy on Kubernetes, the NetworkPolicy, named `agent-proxy-network` in the example, is what limits the pod's network access. To remove it, first stop the proxy. Then apply a fixed policy before starting the proxy again, so the proxy never runs without one.

Stopping has a cost that Ingrid plans for. While the proxy is down, a runner that registers through it can't start and its API calls fail. If the outage outlasts the runner's lease, the runner can be removed and then exits, interrupting its sessions. When she only needs to correct a rule, she can fix the policy and apply it again with `kubectl apply`.